**Roles in a Claude for Teachers organization**

Roles determine which features, models, and connectors each teacher can use in a Claude for Teachers organization run by a US K-12 school or district. Admins assign roles in Organization settings, the same area where they manage the organization's members. The capability is one of the standard Claude Enterprise admin controls that come with the free organization. Members are school staff, because Claude for Teachers is for educators and does not include student accounts.